**One catalog for several teams**

Elena runs developer tooling for a company with mobile, web, and infrastructure teams. She keeps a wiki page of links to the Claude Code add-ons each group has built, and people keep asking her where to download them.

Those add-ons can be plugins, which are bundles of skills, hooks, subagents, and MCP servers packaged as single installable units. The way to distribute plugins across teams in Claude Code is a plugin marketplace: a catalog that lists plugins and where to fetch each one.

For a developer on any of Elena's teams, the process has two steps. They add the marketplace once, and from then on they install plugins from it by name. The marketplace holds each plugin's location, so a web developer who wants the infrastructure team's plugin needs only its name.